# The Zapier MCP server's tools, grouped by job

The build-connector skill in Anthropic's Small Business plugin turns to Zapier when no native Claude connector exists for a business owner's app. Its reference file, `use-zapier.md`, lists eight tools on the Zapier MCP server, and they fall into a few groups.

Finding an app is the work of `discover_zapier_actions`, which searches Zapier's app catalog and takes `app` as a free-text query. It returns a `selected_api` value, the identifier that `enable_zapier_action` needs in order to enable an action for that app. The counterpart, `disable_zapier_action`, removes an action and serves as the trim step after every enable.

Accounts are handled by a pair of tools. `list_zapier_connections` lists the owner's connected accounts for an app, while `manage_zapier_connections` connects a new account, sets the app's default connection, or both. The reference marks these two as undocumented in `docs.zapier.com/mcp/how-tools-work.md`, even though the step that connects an app's account depends on them.

Running an action splits by type. `execute_zapier_read_action` runs a search or read action. `execute_zapier_write_action` runs a write or create action, which has real and often irreversible side effects.

The remaining tool, `inspect_zapier_actions`, shows what is currently enabled. One naming trap surrounds it: Zapier's own tool descriptions sometimes refer to `list_enabled_zapier_actions`, an old name. No such tool exists any longer, and the reference directs Claude to `inspect_zapier_actions` instead.